# The five decisions of a Claude Enterprise rollout and their owners

Rolling out Claude Enterprise means making five decisions:

1. **Structure & Identity** covers organizations and groups.
2. **Access** covers surfaces and connectors.
3. **Governance** covers customization.
4. **Spend** covers caps and escalation.
5. **Visibility** covers measurement and retention.

Two preparatory steps come before any of them. First, the administrator leading the rollout names an owner for each decision. Second, the administrator runs an intake, a questionnaire that flags which decisions need extra attention at that particular company. Ownership matters because a decision that belongs to nobody is one of the quickest ways for a rollout to stall.

There is no fixed headcount. Depending on the size of the company and its rollout strategy, a single person may hold several of the five decisions, or five different people may hold one each.

Job titles are a poor guide to finding these people. Titles differ too much from one company to another, and some of the roles have never needed to exist: a company may never have had a "Claude spend owner." The better test is what the role requires, meaning what the person is accountable for and what they are able to commit.

The word "owner" carries two meanings here. A decision owner is whoever decides one of the five questions, while the Owner is the person who holds the Owner role in Claude Enterprise. The Owner takes part in all five decisions, but two of them usually escalate to someone else. Spend lands with whoever commits the budget, and Visibility lands with whoever answers for data risk.